Oleg is writing a small internal form that lets his hospital-software team request workspace access for their automation accounts. He needs to know which inputs to collect and where each goes in the request.

The form will call the Claude API's Add Workspace To Service Account endpoint, `POST /v1/organizations/service_accounts/{service_account_id}/workspaces`, which takes these inputs:

- In the path: `service_account_id`, a string with the ID of the service account.
- As a header: `anthropic-version`, an optional string.
- In the body: `workspace_id`, the tagged ID of the workspace to add the account to.
- In the body: `workspace_role`, the role to assign to the account in that workspace.

Three form fields are therefore enough: account, workspace and role. The backend authenticates with an OAuth access token that has the `org:admin` scope, since Admin API keys are not accepted here.